"What exactly do I connect?" asks the cloud administrator of a grant-proposal drafter used by nonprofits. The product is moving toward three clouds, and each nonprofit already has a user profile, Claude Platform's record of an end customer, in the company's Claude API organization.

The thing linked to the organization holding those profiles depends on where Claude runs:

- For Amazon Bedrock, it is the AWS account.
- For Vertex AI, it is the Google Cloud project.
- For Microsoft Foundry, it is the organization that holds the Foundry resource, and only deployments hosted on Anthropic qualify.

Each link must be in place before any `uprof_` ID is sent from that cloud, so the administrator finishes linking before developers ship the attribution code. On Bedrock and Vertex AI a successful response doesn't confirm that the ID matches a profile, and on Bedrock only certain models and endpoints take the ID.